Request parameters for a streamed tool run are wrapped before they reach the runner. With the beta streaming tool runner of the Claude API Go SDK, a helper that executes Claude's tool calls, the request goes into a field called `BetaMessageNewParams`, and a neighboring field, `MaxIterations`, takes a number such as 5. The struct that holds both fields is `anthropic.BetaToolRunnerParams`.

```go
runnerParams := anthropic.BetaToolRunnerParams{
    BetaMessageNewParams: params,
    MaxIterations:        5,
}
runner := client.Beta.Messages.NewToolRunnerStreaming(tools, runnerParams)
```